A developer at a data-center colocation company has spent an afternoon on a regular expression that splits contracts at clause headings, and every new contract layout breaks it. The goal is only to get pieces small enough to summarize one at a time with Claude through the Claude API.

Anthropic's Python example of meta-summarization (summarize each chunk, then combine the chunk summaries) uses a much simpler splitter:

```python
def chunk_text(text, chunk_size=20000):
    return [text[i : i + chunk_size] for i in range(0, len(text), chunk_size)]
```

The default chunk size is 20,000 characters; the unit is characters, not tokens. The slices are consecutive and do not overlap, since each starts where the previous one ended. A 50,000-character contract becomes three chunks of 20,000, 20,000 and 10,000 characters. The function counts positions only and ignores headings, so a cut can land inside a clause.